**Q: What does bdct-tester do?**

The bdct-tester agent belongs to the Swagger Contract Testing plugin in the Claude marketplace. BDCT stands for Bi-Directional Contract Testing, and the agent is described as an agentic BDCT driver. It is intended for users who want to implement a full BDCT flow end-to-end, and part of its work is generating high-coverage consumer Pact tests. It is one of six agents in the plugin. BDCT also appears elsewhere in Swagger Contract Testing: the drift-testing skill, which verifies API implementations against OpenAPI specifications with the Drift CLI, supports it too.